# Pull request review or scheduled scan: two uses of the Claude Security action

The Claude Security plugin for Claude Code, published in the `anthropics/claude-plugins-official` repository, can run as a GitHub Action that scans code for security vulnerabilities. It has two modes, and a repository can adopt either one or both.

| | Pull request review | Scheduled scan |
| --- | --- | --- |
| Purpose | Catch flaws before they merge | Find flaws in existing code |
| What is scanned | The changes in each pull request | The whole repository |
| Output | A review, followed later by its suggested fixes | A report in the job summary |
| Duration | Minutes to tens of minutes | Minutes to hours |
| Duration depends on | Pull request size | Repository size and model |

The first mode looks at new work, and the second looks at code that is already in the repository. Their results also land in different places. A pull request scan posts a single comment review on the pull request. It never approves the pull request and never requests changes, and a line under the review's heading states whether the check passes and why. A scheduled scan writes its report to the job summary instead.

Both places share one risk. On a public repository, a review or a job summary can disclose a live vulnerability, so choosing one mode over the other does not remove the exposure. Where that is a concern, the plugin's CI documentation advises scanning locally rather than in CI.